**Knowing which requests are still reporting progress in MCP**

A Model Context Protocol (MCP) client has to keep its tokens unique across all active requests, and a server may only send progress notifications for tokens from active requests with an operation in progress. Alongside those rules, specification version 2026-07-28 recommends bookkeeping on each side: the client and the server SHOULD each keep track of the active progress tokens, the values sent as `progressToken`.